# Troubleshooting: Inference hooks breaker trips after large uploads

**Applies to:** Claude Enterprise organizations using Inference hooks with file checks (beta) and **Send file content** turned on. Inference hooks hold prompts, tool calls and files until the organization's AI security server returns an allow or deny verdict.

**Symptom.** Members upload several big files, and afterward ordinary prompts fail or pass without inspection. **Recent errors** on the settings page shows `DlpWebhookStatusError` entries with a detail such as `HTTP 413` · `1.3 MB`.

**Cause.** The server is refusing large request bodies, and an HTTP `413` counts as a failure. Repeated large uploads can produce enough of them to trip the circuit breaker, which stops enforcement after sustained server failures. Prompts are affected because file checks have no separate breaker: file, prompt and tool call failures share one, and a trip ends all of those checks. Whether prompts and files then fail or go uninspected depends on the **Failure handling** setting.

**Fix.**

- Preferred: make the server accept the full request size.
- If it can't: lower **Largest file size (MB)** so that file frames stay below what the server accepts.

**Recovery.** Lowering **Largest file size (MB)** is a change to an Inference hooks setting. Any such change after a trip stops Anthropic's automatic recovery checks, so the breaker will not reset by itself. Once the problem is fixed, turn **Enforce verdicts** back on to reset it.

If you repaired only the server and left the settings alone, automatic recovery can do the reset. Check one thing first: Anthropic's recovery test request is a prompt. A server built to handle only files still has to answer it with a valid verdict, or the breaker stays tripped.